**Q: `latest` worked in one plugin version URL and got rejected in another. And a real ID copied from a different plugin gave 404. What's the rule?**

The Claude Enterprise Plugins API judges the `{version}` path value by its prefix first. Without `pluginver_`, the response is `400`. With the prefix, a value that does not identify a version of the plugin in the URL returns `404`, which explains your ID from another plugin.

The literal `latest` escapes the `400` only on endpoints that accept it. `GET /v1/organizations/plugins/{plugin_id}/versions/{version}` does, resolving it to the version that `latest_version_id` identifies at request time. The download endpoint, `GET /v1/organizations/plugins/{plugin_id}/versions/{version}/content`, requires a version ID, so read `served_version_id` or `latest_version_id` from the plugin first.